**`ant beta:sessions:events send` and `ant beta:sessions:events list`**

`ant beta:sessions:events send` delivers a message to a Claude Managed Agents session, and `ant beta:sessions:events list` is how you read the agent's reply. Together these `ant` CLI commands stand in for `ant beta:sessions connect`, which works only in an interactive terminal. Against a self-hosted server, `ANTHROPIC_BASE_URL` and `ANTHROPIC_API_KEY` must be set for each of them, or `ant` calls the hosted service.